**Can't find a beta version of `CreateInference` in the action list. What authorizes a request that sends `anthropic-beta`?**

The regular action does. On Claude Platform on AWS, each IAM action also authorizes requests that use the `anthropic-beta` header, and beta variants of a route don't require a separate IAM action.

For example, `aws-external-anthropic:CreateInference` authorizes `POST /v1/messages` whether or not the request carries that header. The same holds across the namespace: `CreateBatchInference` covers `POST /v1/messages/batches`, and `CreateFile` covers `POST /v1/files`, with or without it. To work out what a principal needs, look up the HTTP method and route, then grant the action mapped to it. Adding the header to a call on a route that is already permitted needs no policy change.